A startup lawyer tells his AI assistant that the company now only handles data on behalf of its customers. He has forgotten that his saved negotiating positions still include ones written for a company that decides how data is used.

The `/privacy-legal:customize` skill, from the privacy-legal plugin in Anthropic's claude-for-legal repository, includes a guardrail titled "Flag internal inconsistency." If a change would make the privacy practice profile inconsistent, the skill tells Claude to flag the tension.

His case matches the first of its two examples: "processor only" while controller playbook positions are active. The playbook holds data processing agreement positions both as processor and as controller, so the two settings can collide. The second example is "no EU nexus" while SCCs (standard contractual clauses) sit in the default template.